Getting from a feature call to an updated screen takes four steps in the Zoom Video SDK React Native wrapper. An app starts by resolving the helper it needs, for instance the video or share module, from context. It calls that helper's API next, then handles the event callback, and finishes by updating the UI or store. This sequence is the usage pattern laid out in the SDK Architecture Pattern guide of the Zoom plugin, a partner-built Claude plugin in Anthropic's knowledge-work-plugins repository on GitHub.